**Starting the web MCP Inspector for automated MCP App review**

Automation that inspects the rendered widget of an MCP App needs one web MCP Inspector running on the loopback address, with a token and ports that the script knows:

```bash
TOKEN="$(openssl rand -hex 24)"
HOST=127.0.0.1 CLIENT_PORT=6274 MCP_SANDBOX_PORT=6275 \
MCP_AUTO_OPEN_ENABLED=false MCP_INSPECTOR_API_TOKEN="$TOKEN" \
mcp-inspector --web &
```

A single launch is enough. Two ports appear because the app's UI comes from a sandbox port of its own, separate from `CLIENT_PORT`. The variable that fixes this second port at `6275` is `MCP_SANDBOX_PORT`.